**With Claude Managed Agents, do I describe the agent inside the session request, or is it set up somewhere else first? My plan was a single call.**

Plan on two calls, in a fixed order. An agent is a saved configuration, and a session requires one that already exists, so every flow begins by creating it:

```
POST /v1/agents      CreateAgent
POST /v1/sessions    CreateSession
```

The session request then points to the agent through its `agent` field. A bare string such as `agent="agent_abc123"` selects the latest version of that agent. In the Python and TypeScript SDKs, the two methods are `client.beta.agents.create` and `client.beta.sessions.create`. Managed Agents is in beta, so raw HTTP requests need the `anthropic-beta: managed-agents-2026-04-01` header, which the SDK adds to these calls automatically.